**Mirroring the main setup for a trial run**

To rehearse beta **Continue with Claude** sign-up, duplicate both halves of the setup. Copy the connector and its authorization server to somewhere the listing doesn't reference; that copy is the test server. Then create another OAuth app in the Claude Console, matching the main app's client type and configuration, register the copy's redirect URI on it, and hand its client ID to the copy. This second app, which can stay unpublished, is the test app.